Four requirements guided the choice of a model at Athena Intelligence, a startup that automates knowledge work for enterprises: reasoning through ambiguity, following complex instructions, maintaining quality across long workflows, and explaining its reasoning within strict compliance frameworks. Founder and CEO Brendon Geils listed them in an Anthropic customer case study and named the model family that met them, saying that "Claude was the best fit."